**Memo to the infrastructure team: requirements for hosting our agent's worker**

We are adopting async tools in Claude Managed Agents, which is in beta under the header `managed-agents-2026-04-01`. Our worker will be self-hosted on a cloud platform. This memo explains what we need from you and why.

**Background.** With async tools, the agent calls its tools from scripts. Permission policies are applied to each call that a script makes, and a call that needs confirmation stays unstarted until we allow it. That control is weakened if the script can give the confirmation itself, and a script can act with any credential that its calls are able to use.

**Requirement 1: no Developer API key and no Claude API access token for the agent.** If a script's calls can use either one, the script can confirm its own call.

**Requirement 2: isolate the worker's cloud identity.** The same self-confirmation is possible when a script's calls can use the self-hosted worker's AWS or Google Cloud credentials. Tool calls must run somewhere that has no path to those credentials.

**Requirement 3: block the cloud metadata server.** Tool calls must also be unable to reach the metadata server. Please treat this as a separate item and verify it from the place where tool calls run.

**Why the agent's judgment is not a substitute.** Our tools return emails and web pages that we do not control, so their output is untrusted. We will not depend on how the agent reads a result to hold back a risky step. The application team will place approvals on the actions themselves, and these three requirements keep scripts away from the credentials that would let them confirm their own calls.